**Q: New to all this. I bought my Claude plan in the Android app and it's still running. Who do I ask about a refund, and is there anything I should do to prepare?**

Ask the Claude Support team. For an active subscription purchased on Claude for Android, the team has to check your refund eligibility before it can assist with a refund. Include any relevant details in your first message so that the team can work on the request. A refund isn't guaranteed, since Claude plan payments are non-refundable except where Anthropic's Consumer Terms of Service expressly provide for it or the law requires it.